**Why would the Claude API insert a cache breakpoint I never asked for? And does every request get one?**

It saves repeated work inside one request. When Claude uses a server tool such as web search, web fetch or code execution, the request can run several iterations of an agentic loop, and the prefix grows along the way. By placing a breakpoint on the server tool result before the next iteration, the API lets later iterations read that growing prefix from cache instead of processing it again.

Only requests that already use prompt caching receive it. Your request needs at least one `cache_control` marker of its own, such as `"cache_control": {"type": "ephemeral"}` on the last tool in `tools`. With no marker, the API adds no automatic breakpoint.